Every Monday, the general counsel of a logistics company finds the same pile waiting: vendor agreements to read, confidentiality agreements to sort, and emails that need nearly identical answers. He wants to know how much of this recurring work a tool could take on while still following his company's own rules.

Anthropic's Legal Productivity Plugin, from the GitHub repository anthropics/knowledge-work-plugins, automates five kinds of work: contract review, NDA triage (sorting incoming non-disclosure agreements), compliance workflows, legal briefings and templated responses. All five are configurable to an organization's specific playbook and risk tolerances. The playbook is the team's set of standard negotiating positions, written in a local settings file named `legal.local.md`.

He would therefore record his company's positions in that file first. Licensed attorneys should still review the AI-generated analysis before anyone relies on it for legal decisions.